Customers of a travel-planning app report that the screen shows only a spinner while the Claude agent behind it makes one tool call after another. They can't tell whether it is working or stuck. The developer's first idea is to attach "please give an update" to every step.

The Claude API has a more targeted pattern, currently in beta. The agent loop counts silent steps, meaning tool-calling steps that show the user nothing. After several in a row, it sends a turn-scoped system message, an instruction that lasts until the next user message, asking Claude for an update. Waiting for several silent steps means the reminder arrives only when it's needed.

The message has `"role": "system"` and `"clear_at": "next_user_message"`, and it goes after the tool results. Anthropic's example waits five silent steps, runs on `claude-opus-5-6`, and sends the betas `thinking-display-updates-2026-08-18` and `mid-conversation-system-clear-at-2026-08-21`.